**Questions and answers: Carta in Claude for investors and Carta Law clients**

*What is the Carta integration for Claude meant to do?*
It places cap table data (records of who owns a company's equity) and investor data directly in an AI workflow. Carta's listing on the Claude marketplace says users can "Ask questions, run scenarios, and uncover insights without context switching." Context switching refers to leaving one application to look something up in another.

*Is it useful only to companies that manage a cap table?*
No. Investors and Carta Law clients each have capabilities described for them as well.

*Which data can an investor reach?*
Four kinds are available through the integration: fund performance, investment metrics, company financials and accounting data. An investor could, for instance, ask Claude about a fund's performance and then turn to a company's financials.

*What can a Carta Law client ask about?*
A client can ask about their legal work. The answers are drawn from live matter data, a matter being a single piece of legal work.

*Are signed documents covered for Carta Law clients?*
Yes. In addition to live matter data, answers can draw on information extracted from executed documents, which are documents that have been signed.

*What does the listing say about security?*
The Carta listing states that "your Carta data remains secure and integrated" while users ask questions and run scenarios.